**Q: I made a worktree myself with `git worktree add`, went into its `src/` folder and ran `claude --resume`. Claude Code wouldn't re-enter the worktree. What did I do wrong?**

The launch directory is the cause. When you resume from inside a worktree other than one Claude Code created with git under `.claude/worktrees/`, Claude Code re-enters it only if it can vouch for it from there. It declines in three cases:

- the worktree is its own repository
- the worktree has no git metadata
- you launch from a subdirectory of a worktree you created with `git worktree add`

You hit the third case. Go to the main checkout and run `claude --resume` from there. Worktrees Claude Code created with git under `.claude/worktrees/` are re-entered even when you launch from inside them.